**Design review: who calls GitHub in an MCP application?**

*Proposal under review:* a chat application built on Claude will answer questions about a user's repositories using the Model Context Protocol (MCP) and an MCP server for GitHub. The draft says that Claude runs the tool, that the application's server builds protocol messages by hand, and that the MCP client calls the GitHub API.

**Comment 1: Claude's role.** Claude decides that a tool is needed and specifies which one. Execution starts with the application's server, which asks the MCP client to run that tool. The client does so by sending a `CallToolRequest` to the MCP server. Please rewrite this step so the application's server triggers the run.

**Comment 2: protocol handling.** Hand-building messages in application code repeats work that the MCP client already does. The client takes care of message exchange and protocol details, which leaves the application free to focus on its own logic while still using external tools and data sources.

**Comment 3: the external call.** The MCP server makes the actual GitHub API call. GitHub's response travels back through the MCP server and reaches the MCP client as a `CallToolResult`.

**Comment 4: describing the client.** Replace the draft's wording with this: the MCP client bridges communication between our server and MCP servers, and it is our access point to all the tools an MCP server provides.